A language-learning startup uses Claude in several ways: a conversation partner, live streamed corrections and bulk exercise generation. Refusals, where the model declines a request, can turn up in any of them, and the lead developer wants a plan for each.

Claude Platform's refusals and fallback examples cover four patterns, each with a sample and its result:

- **Retrying on another model in your own code:** detect the refusal, resend to a second model and keep the conversation there. This suits the conversation partner.
- **Streaming with server-side fallback:** show text live, mark where another model takes over and find which model answered. This suits corrections.
- **Recovering from a rejected fallback credit retry:** step down through simpler retries without running server tools twice.
- **Retrying refused batch requests:** send them to another model in a second batch. This suits exercise generation.